**Q: Three Claude tiers, several effort levels, one eval, and a mandate to spend less. What gets run first?**

Run the most capable new-generation tier that is still cost-plausible, meaning it survived a price-projection screen, and set it to low effort. With tiers as rows and effort as columns, that is the top-left cell, where the staircase walk begins: down a tier on a pass, right to more effort on a fail.

There are three reasons. A pass prunes in one direction and a fail in the other, so the next move is never in doubt. The cell is that tier's cheapest, which bounds the first probe's cost. It also opens a regime test: if the whole top row misses your quality floor, the upgrade is about quality, not savings.